**Creating, finding and archiving a tunnel from Rust (beta)**

A Rust developer looking for a way to delete or edit a tunnel will find neither call in the Anthropic Rust SDK. What the SDK does offer is archiving, `POST /v1/tunnels/{tunnel_id}/archive`, sent by `archive(TunnelArchiveParams)`. Making a tunnel means `POST /v1/tunnels` through `create(TunnelCreateParams)`, and reading one by ID means `GET /v1/tunnels/{tunnel_id}` through `retrieve(TunnelRetrieveParams)`. Each of those three resolves to a `BetaTunnel`. Browsing tunnels uses `GET /v1/tunnels` through `list(TunnelListParams)` and resolves to `Page<BetaTunnel>`. The beta accessor that holds these methods is `client.beta().tunnels()`.

```text
client.beta().tunnels().archive(TunnelArchiveParams)  -> BetaTunnel
```